Kenji maintains a C++ training-room application on the Zoom Video SDK and has to total the minutes everyone has spent in a session, including people still connected. In the Zoom plugin's minutes-calculation guide, the C++ `UsageTracker` stores one `ParticipantUsage` record per user ID in a `std::map`, with times from `std::chrono::system_clock`:

```cpp
struct ParticipantUsage {
    std::wstring name;
    std::chrono::system_clock::time_point joinTime;
    std::chrono::system_clock::time_point leaveTime;
    bool hasLeft = false;
};
std::map<std::wstring, ParticipantUsage> participants;
```

Its `calculateTotalMinutes()` uses `leaveTime` when `hasLeft` is true and the current time otherwise, converts each span with `duration_cast<std::chrono::minutes>`, and adds them up:

```cpp
double calculateTotalMinutes() {
    auto now = std::chrono::system_clock::now();
    double totalMinutes = 0;

    for (const auto& [id, participant] : participants) {
        auto endTime = participant.hasLeft ? participant.leaveTime : now;
        auto duration = std::chrono::duration_cast<std::chrono::minutes>(
            endTime - participant.joinTime
        );
        totalMinutes += duration.count();
    }

    return totalMinutes;
}
```